**The `files[]` body parameter of Create Skill Version**

`files[]` is the body parameter of the Claude API's Create Skill Version endpoint (`POST /v1/skills/{skill_id}/versions`). It is an array of files to upload for the skill, sent in a `multipart/form-data` body. Two rules apply to its contents: all files must be in the same top-level directory, and a SKILL.md file must be present at the root of that directory. With curl, the parameter is written like this:

```bash
-H 'Content-Type: multipart/form-data' \
-F 'files[]=@/path/to/file'
```